Strict schema validation of tool calls requires structured outputs on the native Claude API. An OpenAI SDK calling Claude through Anthropic's compatibility layer does not provide it, because the layer disregards a function definition's `strict` field. The rest of the definition, namely `name`, `description` and `parameters`, works fully. This holds for `tools[n].function` and for entries in `functions`, the field OpenAI deprecated in favor of `tools`.